Extended thinking gives earlier Claude models a fixed thinking budget, set with `budget_tokens`, where adaptive thinking isn't available. The setting is deprecated on Claude Platform, and migration moves its requests to adaptive thinking and effort. The API reference describes its request fields as `thinking_config_enabled` on `messages`. Its blocks, display, streaming, and billing follow the rules that govern adaptive thinking.